# Briefing: Events in Zoom Component View

Zoom Meeting SDK Web Component View, the `ZoomMtgEmbedded` client that embeds a Zoom meeting in a page element, reports meeting activity through named events. The Component View skill in the partner-built Zoom plugin (anthropics/knowledge-work-plugins) lists them by group.

**Subscribing.** A listener is attached with `client.on('event-name', callback)` and removed with `client.off('event-name', callback)`.

**Connection.** The `connection-change` event carries `payload.state`, which is 'Connecting', 'Connected', 'Reconnecting' or 'Closed'. For the closed case, the skill's example takes the cause from `payload.reason`:

```javascript
client.on('connection-change', (payload) => {
  if (payload.state === 'Closed') {
    console.log('Reason:', payload.reason);
  }
});
```

**Participants.** Three events deliver arrays of users. Those who joined arrive in `user-added`, those who left in `user-removed`, and those whose properties changed in `user-updated`. The skill's `user-added` handler walks the array with `payload.forEach` and reads `displayName` from each user.

**Audio, video and sharing.** Each medium has a state event and a statistics event. Audio has `active-speaker`, which gives the current active speaker, and `audio-statistic-data-change`. Video has `video-active-change`, which signals that video state changed, and `video-statistic-data-change`. Screen sharing has `active-share-change` and `share-statistic-data-change`.

**Chat, recording and devices.** Chat messages come through `chat-on-message`, and recording status through `recording-change`. The two media device events are `media-sdk-change` and `device-change`. In the skill's example the `device-change` callback accepts no payload:

```javascript
client.on('device-change', () => {
  console.log('Device changed');
});
```